Every time a counterparty draft arrives, paralegal Wen downloads it from the firm's contract system, finds the current playbook and uploads both to Claude. She would rather Claude fetched them.

Connectors in Claude Cowork link Claude directly to those systems. Wen adds one connector for each tool she wants Claude to use, and she controls the permissions and access.

If her team runs contracts through Ironclad, the Ironclad connector pulls the counterparty draft and the playbook from the Ironclad workflow. The clause table and the redline are written to her working folder, the folder she added in the Claude desktop app.

If the team uses NetDocuments, that connector reads the incoming draft and the playbook from the matter workspace, and the clause table is written to the working folder.